The same survey-charting script that worked all week now fails on its first import. A city-guide publisher has just moved its agent's command execution from Anthropic's containers to a bare virtual machine of its own.

Nothing changed in the agent; the surroundings did. With Claude Managed Agents (beta), a cloud environment gives each session a fresh Linux container in which common languages, databases and utilities are already installed, and you choose any extra packages to add. A self-hosted sandbox comes without those preinstalled runtimes and packages. It has whatever your worker provides, the worker being the program you run to execute the agent's bash and file tool calls.

The publisher can install the language runtime and charting package where the worker runs commands. If its tools don't need to run on infrastructure it controls, the default cloud environment is the simpler fit.